**End-to-end TypeScript snippet for Managed Agents, agent plus session?**

It takes two calls in Claude Managed Agents. The first creates the agent, and the second starts a session that points at it. `environmentId` is the ID of an environment you already have, which is the template used to provision the container.

```ts
const agent = await client.beta.agents.create({
  name: "Coding Assistant",
  model: "claude-opus-5-6",
  system: "You are a helpful coding agent.",
  tools: [{
    type: "agent_toolset_20260401",
    default_config: { permission_policy: { type: "auto" } },
    configs: [
      { name: "web_fetch", enabled: false },
      { name: "web_search", enabled: false },
    ],
  }],
});

const session = await client.beta.sessions.create({
  agent: agent.id,
  environment_id: environmentId,
  async_tools: { type: "enabled" },
  title: "Hello World Session",
});
```

The model, system prompt and tools belong to the agent. Passing `agent.id` as a string selects the agent's latest version. `async_tools` can only be set at creation, and it changes how your client answers tool calls.